"Anything from the desktop app is safe, so approve it without looking." A developer at a ticketing platform proposes this shortcut to lighten the service that vets staff requests to Claude.

The shortcut trusts a label that Anthropic doesn't verify. In Inference hooks, available only to Claude Enterprise organizations, each request to the AI security server carries `source.application` (the Claude product, such as `claude-code`) and `source.client` (the kind of app, such as `"desktop"`). Both can depend on what the app reports about itself. They are advisory routing metadata, not a trust boundary, and a security-critical allow or deny decision must not rest on them alone. The developer can still use them to pick a log stream or sort requests into queues. The verdict should also depend on other evidence, such as the content of `messages`, whichever app the request claims to come from.